Three steps take a user from nothing to asking Claude about their sales outreach: install the extension, enter the API key for the outreach platform, and begin asking questions. None of these steps involves writing code, according to the Claude marketplace listing that describes them. That listing belongs to La Growth Machine (LGM), the multichannel sales outreach platform whose API key the user supplies.